`extraKnownMarketplaces` registers a plugin marketplace in a Claude Code team settings file, and `enabledPlugins` enables a plugin from it. Below, the marketplace `acme-tools` comes from a GitHub repository and the plugin is `code-formatter@acme-tools`.

```json
{
  "extraKnownMarketplaces": {
    "acme-tools": {
      "source": { "source": "github", "repo": "acme-corp/claude-plugins" }
    }
  },
  "enabledPlugins": { "code-formatter@acme-tools": true }
}
```

The marketplace entry takes effect after each person trusts the folder. A plugin from an external source such as a GitHub repository still has to be installed once by each person.